**I always set `temperature` on my Claude calls. After upgrading to `anthropic-version: 2026-10-21` I get a 400. Is there a model that still accepts it?**

Not under that API version. Claude API version `2026-10-21` removes three request parameters from the Messages API: `temperature`, `top_p`, and `top_k`. A request that sends any one of them returns a 400 error on every model, so changing models won't clear the failure.

The fix is to delete those fields from the request body. Since the error comes from sending the parameter at all, picking a different value doesn't help. Look through shared helpers and wrapper code as well, in case a default `top_p` or `top_k` gets added to requests somewhere other than the call you edited.